Keiko, a backend developer, expects Claude Code to ask her to sign in with Google the way it asked her teammates, but the prompt never appears on her workstation. Her model requests are being signed with a credentials file instead.

Her organization configured in-app sign-in to its cloud provider through the Enterprise Admin Console. When a computer's managed settings set certain cloud credential variables, Claude Code neither uses nor offers in-app Google, Workforce Identity, or Entra ID sign-in on that machine. It signs model requests with the credentials on the computer, such as the file that `GOOGLE_APPLICATION_CREDENTIALS` names.

Keiko runs `/status` in Claude Code and reads the **Managed settings (remote)** row. It names the variable and shows this message:

```
your organization's sign-in to its cloud provider is not used
```

She passes the variable's name to her administrator, who looks after the managed settings.